**Backlog triage: four tickets filed against a Claude API research platform**

**Ticket A: add compaction and context editing to the FAQ responder. Closed.** The cost profile shows two or three turns per conversation. Agent-loop hygiene (context editing, compaction, client-side pruning, subagents) is relevant only to deep loops with bulky, accumulating results. A loop this short never triggers them, and the machinery would be overhead.

**Ticket B: delegate "find the release year in these 30 pages" to a subagent. Accepted.** A subagent is a nested loop that absorbs its own heavy tool results and hands one line back to the parent. This lookup is self-contained, and it can optionally run on a cheaper model, subject to the eval.

**Ticket C: delegate "gather evidence for the final recommendation" to a subagent. Closed.** The parent model makes that recommendation and needs the intermediate evidence to judge well. One returned line would hide it.

**Ticket D: the deep research agent fills its context window; delete old tool results in our own code. Accepted with changes.** This agent uses a model that runs the preserved-thinking check, which compares the conversation as the client sent it. A client-side trim counts as a history edit. The same clearing done by server-side context editing, or by server-side compaction (summarize and continue), does not, so those are the safe routes.

The revised ticket uses context editing to make room, not to save money. It sets the trigger high so that clears are infrequent and come in a few large batches, not every turn. It also sets `clear_at_least`, the minimum a clear must remove, so any clear too small to be worth its cache write is skipped.